A full `client.beta().sessions().create(...)` call in the Java SDK opens a Claude Managed Agents (beta) session for an agent and an environment that already exist, shown below as `agent` and `environment`. The request pins the agent's ID and version, names the environment, turns on async tools and sets a title. Calling `session.id()` on the result gives the new session's ID.

```java
var session = client.beta().sessions().create(SessionCreateParams.builder()
    .agent(BetaManagedAgentsAgentParams.builder()
        .id(agent.id())
        .version(agent.version())
        .build())
    .environmentId(environment.id())
    .asyncTools(BetaManagedAgentsSessionAsyncToolsEnabledParams.builder().build())
    .title("Quickstart session")
    .build());
System.out.println("Session ID: " + session.id());
```